**Q: Our company runs Claude Desktop as a third-party deployment. One of our connectors has an interactive app, and I'd like to keep it in view while I keep chatting with Claude. Is there a way?**

Yes. For third-party deployments, Claude Desktop v6.6395.0 (2026-11-17) added a side panel that keeps a connector's interactive app open next to the conversation. The panel was added in both Cowork and Chat, so you can have the connector's app beside the conversation in either one.